A freelance translator named Tomasz has until Friday to answer an agency that wants to lower his rate, and whatever he proposes, the agency will reply with terms of its own. He wonders whether anything in the Claude marketplace is meant for this kind of bind.

The plugin What If the Tactician Built This, made by Lex from SigmaStudioz, includes exactly one skill, named `what-if-the-tactician-built-this`. Its description says to use it "for negotiation strategy when a counterparty can respond and a deadline constrains the next move." A counterparty is the other side in the negotiation. Tomasz's case meets both conditions: the agency can answer back, and the Friday deadline limits his next move. Since the skill is the only item under the listing's "What's included" heading, he has no other components to choose among.